**Giving PHP middleware the options of a request attempt**

Middleware that needs the options of the attempt it is handling has been able to receive them, optionally, since the Anthropic PHP SDK release of 2026-07-01. That release was version 0.35.0, and what it passes along is the attempt's `RequestOptions`. The underlying client feature, request middleware, predates it: the PHP SDK introduced that on 2026-06-18 in version 0.30.0.